**Reviewer's Questions and Answers on an aia-generation Draft**

These questions apply to a draft AI impact assessment from the aia-generation skill, which is part of the ai-governance-legal plugin in Anthropic's claude-for-legal repository.

*The risk table says "AI hallucination." Is that acceptable?*
No. The skill rejects the entry because it is true of every LLM and therefore says nothing. Its sample replacement is: "Model may generate plausible but incorrect legal citations — support agents have no current verification step before sending to customers."

*What about "Vendor risk"?*
The skill calls that label circular. Its illustrative improvement identifies a contract problem instead: a vendor's terms allow training on API inputs by default, and without an opt-out confirmed in the agreement, customer support messages may be used to train the model.

*The system relies on a new vendor. What should the draft say?*
It should carry a flag that, if there is no reviewed AI addendum for that vendor, this command is to be run before production:

```
/ai-governance-legal:vendor-ai-review
```

*Should the draft specify how to build the fix?*
Designing mitigations is outside the skill's job. The assessment describes what needs mitigating and leaves the design of the fix to engineering.

*Does a finished draft mean the deployment is approved?*
It does not. The skill approves nothing, and a human signs the assessment.

*Can it serve as an EU AI Act conformity assessment?*
It cannot. Where that regime or another requires a formal conformity assessment, the work is a separate exercise needing external legal review and technical documentation that go beyond the skill's output.